An administrator may raise a Claude Enterprise member's cap through the Spend Limits API and then find that the member's request for a higher limit still shows as pending. That outcome is expected when the cap was set directly. A direct write stores the member's individual limit, known as a per-user override, and makes no change to the increase request. The endpoint with this behavior is `POST /v1/organizations/spend_limits`.